A developer building a lease-review tool for property managers notices that the same 40-page lease is sent again with every question a user asks. Soon she also wants a longer-running agent to work through those leases, and she wonders whether that needs a second storage system.

The Files API covers both uses. It stores an upload once and returns a `file_id`, an identifier that later requests use in place of the content. On the Claude API, the Files API is available with the Messages API and with Managed Agents, on all models.

For single questions, she places the `file_id` in a `document` block of a Messages request, choosing a model that supports the lease's file type. For the agent, she mounts the uploaded lease in the Managed Agents session's sandbox as a session resource, where it appears read-only under `/mnt/session/uploads`.